# Two folder procedures compared: imported project and merged project

After an import, Claude Desktop on third-party (3P) has two situations in which you add a folder by hand. Both start with **Add** next to **Folder** on a project's page, or with the **+** next to **Context** before version 19.9903.0. They differ in which project you open and in how you use the **Recent** list.

**Case A: the project already has its folder, but Chat can't read it.** An import puts a folder on each project, and in Chat, Claude can't read it until you add it again, once per imported project. Open the *imported* project's page and click **Add**, then **Choose a folder** if the menu shows it. The folder appears under **Recent**, dimmed and not selectable, so use the entry only to note the path under its name. Select **Choose a different folder** and pick the folder at that path. Finish by starting a new conversation in the project, where Claude can read the files. An administrator can also limit which folders Claude reads.

**Case B: a merge left the folder behind.** **Merge into existing** moves a same-named imported project, the duplicate, into an existing project. Before Claude Desktop 20.10192.0, the merge doesn't add the duplicate's folder. Open the *existing* project's page and click **Add**. Select **Choose a folder** first if it appears in place of **Recent**. Then select the duplicate's folder directly under **Recent**. Use **Choose a different folder** if the menu doesn't list it.

In case A, **Choose a different folder** is a required step. In case B, it is the fallback.